**Q: My designs are small proteins, though for a different target. I'm assuming I can simply reuse the reference panel from the Binder Gauntlet back-tests for the developability comparison?**

You can. The back-tests page (binder-gauntlet/backtests.md in Anthropic's anthropics/life-sciences repository) says to keep its panel of marketed, clinical-stage and research small proteins if your designs are small proteins. If they are not, it says to pick reference proteins of your own modality and size that have public sequences. It points to two places to find them: INN records in ChEMBL, and deposited structures, with the binding partner included where such structures exist. Either way, the reference proteins and your designs then go through Part B, the "developability profile", of the `binder-gauntlet` skill.